**Is plan-payroll limited to the connectors it names? One of the tools we use isn't on the list.**

No. The plan-payroll skill in Anthropic's Small Business plugin calls its named connectors "the tested paths, not a wall." When an owner wants the flow to use a tool that isn't connected or isn't listed, Claude is told to offer `build-connector`. That skill checks the connector directory first and otherwise connects through Zapier, and it never hand-builds against a raw API. After the connection exists, the new tool joins plan-payroll like any other optional connector. The same approval gates apply to it as to the listed ones.